**`domain_limit_exceeded` and adding a host without a new entry**

`domain_limit_exceeded` (status `400`) comes back from the Claude Tag API once a Bundle is at its domain limit, with this message:

```text
the bundle holds as many Bundle Domains as it can
```

A host can still be covered by adding it to an existing domain entry, provided that entry has the action, ports, methods, and paths you want. Deleting an entry first is the other option. The API is in beta for Claude Enterprise organizations only.